Reaching the last event of a Claude Messages API stream, `message_stop`, does not finish the application's work. The code should also look at why the response ended and handle that outcome. The reason appears shortly before, in the `message_delta` event, where a finished web search response from `claude-opus-5-6` reports `"end_turn"`, for example. The field to read and act on after every completed stream is `stop_reason`.